Who holds the key that encrypts an organization's Claude data? It can be Anthropic, through an Anthropic-managed key, or it can be the organization, with a key kept in its own key management service. The second choice is open whether the data sits on Anthropic-managed storage or goes to the organization's own bucket under Enterprise Frontier Safeguards (EFS), the beta Zero Data Retention offering for eligible organizations. Anthropic calls it a customer-managed key and recommends it for EFS.